To pick up a chat that was copied from Claude for Government Web (the web app) into Claude Desktop, send a message in it. On your first message in each such conversation, Claude Desktop asks you to confirm with a prompt reading **Resume imported session?**. The conversation carries on after you click **Trust and resume**.